`states.get(call.id) ?? call.evaluated_permission` yields the value on which `nextStep(call)` branches in the Claude Managed Agents (beta) TypeScript reference custom tool loop:

```typescript
function nextStep(call: ToolCall) {
  const state = states.get(call.id) ?? call.evaluated_permission;
  if (state === "ask") return confirm;
  if (call.type !== "agent.custom_tool_use" || state === "deny" || state === "closed") return;
  if (state === "allow") return run;
  return () => Promise.reject(new Error(`Not running ${call.id}: its permission is ${state}`));
}
```

`confirm` asks the user and applies to any call type. `run` executes the tool and applies only to allowed custom calls. A custom call with some other value is rejected, never run.